**Since the Checkout.com plugin for Claude connects to my Production account, it can change things in there too, correct?**

No. The Claude marketplace listing for the Checkout.com plugin marks access to the Production account as read-only. Through the Checkout.com MCP, which is what the listing calls the plugin's set of documentation and payment tools, you can look up four kinds of information in your Production account: payment details, payment history, entities and processing channels. Those are lookups and not edits. Separately from account data, the Checkout.com MCP also lets you explore Checkout.com's documentation and API schemas.